Two engineers at a weather data company disagree. One says that a helper which checks the app at the end of a task makes running tests along the way unnecessary. The other suspects that these are different things.

Anthropic's AI-native SDLC playbook of August 21, 2026 says the two should not be confused. The feedback loop is Claude's means of verifying its own work, such as tests, a build or a screenshot diff, and it runs through the whole task as many times as the work requires.

A verifier subagent, a scoped helper from the playbook's Stage 3: Build, is one way to package the final check. It runs in a fresh context window once the session believes the work is done. The reason given is that the verdict is then not colored by the assumptions that produced the code.